**Claude Opus 4.5: effort, thinking budget and status**

Claude Opus 4.5 (`claude-opus-4-5-20251101`) supports effort even though extended thinking is its only thinking mode, and no other extended-thinking-only model does. Configure it in two steps: choose the effort level for the task, then size `budget_tokens`, the thinking token budget, to the reasoning depth required. The model is deprecated on Anthropic-operated platforms. Retirement schedules on partner-operated platforms are set by those partners.